**A successful request is not evidence of BAA coverage**

A Claude API request that uses the web fetch tool can succeed under a zero data retention (ZDR) arrangement, since ZDR does not block the tool. Its success does not show that a Business Associate Agreement (BAA) covers it: web fetch is ZDR eligible ("Yes") yet HIPAA ineligible ("No"). The two ratings answer different questions, and the eligibility tables alone are not enough before sending protected health information (PHI). The further check is the HIPAA Implementation Guide, where web fetch is listed as not covered.